Behavior that the Unreal wrapper carries over unchanged from Zoom's base Meeting SDK is explained in the Windows SDK reference, and developers are pointed there for it. Methods that the wrapper modifies or adds are noted in a different place, the Unreal Meeting SDK API reference itself. This division is reported by the Unreal Reference Map, a file in the Zoom Claude plugin under `partner-built/zoom-plugin` in anthropics/knowledge-work-plugins.